Spark persona classification is the part of the Common Room plugin's Contact Signals guide that sorts contacts by role. It has five personas: Champion, Economic Buyer, Technical Evaluator, End User and Gatekeeper. Spark is one of the research sources, along with RoomieAI, in which the plugin grounds its output. The guide is kept in the contact-research skill of the partner-built plugin in Anthropic's knowledge-work-plugins repository.